**`Plan not copied: The new session starts without a plan file.`**

Claude Code shows `Plan not copied: The new session starts without a plan file.` in VS Code. The message says that the plan was not carried over, so the new session has no plan file. If you need the plan, ask Claude to write it again in the new session. That step matters only when the plan is still needed.